**Q: I assumed high school lessons from Claude's K-12 planning skill would use primary documents only and spend a good chunk of time teaching vocabulary. Have I got that right?**

Both assumptions are off. For grades 9–12 social studies, Anthropic's `k12-lesson-plan-creation` skill calls for challenging primary and secondary sources, which students source, contextualize and corroborate independently. Discipline-specific and college-level vocabulary is assumed or quickly reviewed. Background knowledge comes through complex texts, and students are expected to take notes and synthesize. The analysis questions in this band push students toward constructing an argument and acknowledging counterevidence.